An open-source library for generating unit tests needs a compatibility table in its README. Contributors reach Claude through different clouds, and the maintainer has been marking the reason-before-answering option "experimental?" for every provider she hasn't tried.

Those question marks can go. The option is Claude's thinking feature, and its status is stable on each of these platforms:

- Claude API
- Amazon Bedrock
- Amazon Bedrock (bedrock-runtime)
- Claude Platform on AWS
- Claude Models on Google Cloud (Anthropic managed)
- Claude Models on Google Cloud (Google managed)
- Microsoft Foundry

The two Bedrock entries and the two Google Cloud entries are listed separately, and all four are stable. If the table includes a data-retention note, the accurate wording is that thinking is eligible for zero data retention (ZDR), with restrictions that apply to Covered Models.